`postMessage` carries communication between the parent page and the Zoom iframe in the Web SDK Embedding guide of the Zoom plugin for Claude. The parent sends a typed `JOIN_MEETING` message with an explicit target origin, while the iframe's example sends `MEETING_STATUS` with target origin `'*'`.

```javascript
// Parent page
const iframe = document.getElementById('zoom-frame');
iframe.contentWindow.postMessage({ 
  type: 'JOIN_MEETING',
  meetingNumber: '123456789',
  password: 'pass'
}, 'https://your-app.com');
```

```javascript
// Inside iframe (meeting page)
window.parent.postMessage({
  type: 'MEETING_STATUS',
  status: 'joined'
}, '*');
```